Priya, a backend developer at a logistics firm, is setting up a stored login through the Claude API, and the call keeps coming back rejected because of one of the servers she listed. She wants to know whether her company blocked that address or whether it is off limits for any login.

Her response carries HTTP status 400 and the error code `credential_host_not_allowed`. The Claude API beta reference explains it as: "The request includes a host that no credential may reach." The problem is the host itself, because no credential is permitted to reach it. A block that comes from her own organization's network rule has a different code, `credential_host_restricted`.

In her error handler, Priya can match on `error_code`. The `details` field is a `BetaCredentialHostNotAllowedErrorDetails` object, which contains `error_code: "credential_host_not_allowed"`.